A developer at a construction firm validates incoming requests with a strict list of four tool categories. Anything else makes her gatekeeping service throw an exception and answer with an error.

That design is fragile for Inference hooks, the Claude Enterprise-only feature in which Anthropic sends signed requests to an AI security server and expects allow or deny. In a tool call frame, which lists the tool calls Claude produced, each `tool_use` block has a `tool_info.type` saying who runs or provides the tool. The defined values are `"platform"`, `"application"`, `"third_party"`, and `"client"`, but new ones might appear.

For a value it doesn't recognize, the server should return a verdict, not an error. She should accept any string in that field and choose a default decision for unknown types. That fallback path shouldn't expect any other field in `tool_info`, such as `origin` or `tool_type`, to accompany the new value.